Members already signed in to Claude for Government are affected when an administrator tightens the cap on how long a session can last, but not when the cap is loosened. A lower cap, or a first-ever one, reaches existing sessions within up to one idle timeout period. A higher cap, or removing it altogether, applies only to sign-ins made afterward. The Config setting behind this cap is **Maximum session length**.